Aiko does her front-end work in VS Code and adds plugins through the Claude Code extension's plugins dialog. After installing her team's deployment plugin, she was asked for one value, although a colleague had mentioned that the plugin has three settings.

In the Claude Code VS Code extension, a form follows an install from the plugins dialog. It covers the plugin's `userConfig` options, which are the values the plugin's manifest asks users to supply. The form asks for an option when three conditions hold together: the option is unset, it is marked `required`, and it has no `default` value.

Aiko's plugin has one option of that kind. Of the other two, one is optional and one comes with a `default`, so the form had no reason to ask for them.